**I'm writing a tool for conference staff who handle exhibitors in Zoom Events, and it also has to show sponsor tiers. Which scopes are involved?**

Sponsor tiers sit in the same Exhibitors group. The granular OAuth scopes reference in the Zoom plugin for Claude (anthropics/knowledge-work-plugins) lists six scopes there. Creating an exhibitor uses `zoom_events:write:exhibitor`, getting one uses `zoom_events:read:exhibitor`, and listing exhibitors uses `zoom_events:read:list_exhibitors`. Updating an exhibitor for an event uses `zoom_events:update:exhibitor`, and deleting one uses `zoom_events:delete:exhibitor`. Listing sponsor tiers uses `zoom_events:read:list_sponsor_tiers`. Each of the six also has an `:admin` variant, for example `zoom_events:read:list_sponsor_tiers:admin`.